When an AWS organization's resource control policies (RCPs) bar outside accounts, the request to exempt Anthropic's AWS account should go in early. At the same stage, the team settles on a cloud account and a supported AWS region for its Amazon S3 bucket, where Anthropic's recommendation is `us-east-1`. All of this is groundwork for Enterprise Frontier Safeguards, a beta on Claude Platform on AWS.